Calls, direction requests, clicks, location views and search keywords are Google Business Profile data that Claude can work with through Windsor.ai. Reviews and ratings, local posts and photos, and confirmed changes fall in the same area. Within the Claude marketplace plugin Windsor.ai for Organic Traffic, the listing assigns all of these to one skill, called `google-business-profile`.